Students at Amara's coding bootcamp clone unfamiliar open-source projects every week and open them in an AI agent that she built. She noticed that the agent picks up instruction folders from whatever repository is open and asks nobody first.

Those folders are project-level Agent Skills: directories with a `SKILL.md` file, found in places such as `<project>/.agents/skills/`. They come from the repository being worked on, and a freshly cloned project may be untrusted.

A client that implements Agent Skills should consider gating project-level skill loading on a trust check, so that it loads these skills only if the user has marked the project folder as trusted. The check prevents an untrusted repository from silently injecting instructions into the agent's context. Amara adds it, and her agent now skips a cloned project's skills until the student marks that folder as trusted.